**Q: The `environment_id` on my Managed Agents session in Amazon Bedrock is a long ARN instead of a short ID like the session's. Is something off?**

That format matches the reference example. In the sample session returned by the beta Amazon Bedrock Archive Session endpoint, `environment_id` holds the ARN (Amazon Resource Name) of a Bedrock AgentCore runtime:

```json
"environment_id": "arn:aws:bedrock-agentcore:us-east-1:111122223333:runtime/example-sandbox-a1b2c3d4e5",
"working_directory": "/mnt/workspace"
```

The value begins with `arn:aws:bedrock-agentcore:` and ends with a `runtime/` segment, so it looks quite different from a session ID such as `sesn_011CZkZAtmR3yMPDzynEDxu7`. The same example session also reports a top-level `working_directory`, set to `/mnt/workspace`.